**Q: I set `"orientation": "landscape"` on a document in a `k12-lesson-plan-creation` `lesson.json`. I believe Word output ignores that. True?**

True. The Word renderer ignores the setting, while Design pages are laid out wide; leaving it out means portrait. It is one optional field on an entry in `documents[]`, where each entry is a full page:

```
{id, audience: teacher|student, eyebrow, title, meta?, theme?, sections[{heading, blocks[]}]}
```

`meta` and `theme` are optional as well. Each section has a `heading`, which is its title, and a set of `blocks`. A block's `label` is only a short lead-in, and it should not repeat the section's `heading`. A task's name belongs in one of the two places, not both.